A logistics company calls Claude through Google Cloud for shipment summaries and never sets a version header. A developer bumps the Anthropic Python SDK to 2.0.0 as routine upkeep and assumes that the API behavior stays put.

The upgrade changes the API version. Earlier SDK and `ant` CLI versions sent `anthropic-version: 2023-06-01` on every request. The new major versions, such as Python 2.0.0, TypeScript 1.0.0 and CLI 2.0.0, send `2026-10-21`, and their Amazon Bedrock and Google Cloud clients do the same. The breaking changes of `2026-10-21` come along: `temperature`, `top_p`, `top_k` and old response field names such as `actor.email` are gone from SDK types and from CLI flags and output. The upgrade should ship together with the code fixes.

On Amazon Bedrock, `2026-10-21` is available only for Claude 4.7 and later models, so calls to models numbered 4.6 or lower stay on their current SDK version.